A wedding photographer received a venue's vendor form as a PDF with working input boxes, and he wonders what Claude is supposed to do between receiving it and handing back a completed copy.

FORMS.md, part of the pdf skill in Anthropic's anthropics/skills repository, gives Claude four steps for a PDF with fillable form fields, to be done in order. First, Claude extracts a JSON list of the fields. Second, it converts the pages to PNG images and analyzes them to determine the purpose of each field. Third, it writes a `field_values.json` file holding the value for each field. Fourth, it produces the filled PDF. The scripts run from the directory containing FORMS.md:

```
python scripts/extract_form_field_info.py <input.pdf> <field_info.json>
python scripts/convert_pdf_to_images.py <file.pdf> <output_directory>
python scripts/fill_fillable_fields.py <input pdf> <field_values.json> <output pdf>
```

The `field_values.json` file is written between the second command and the third.